A developer used to signaling "still running" from application code and sending the real result afterward has been working with the Messages API's async tools. That habit does not carry over to sessions where the server does the signaling and each tool call gets no more than one result. The second arrangement belongs to Claude Managed Agents async tools, a distinct feature that is enabled per session with the `async_tools` field.